**Workspaces in the Anthropic API Console: The Basic Idea**

A developer who builds on Claude often runs more than one deployment. The same product may exist in a development environment, a staging environment and a production environment, and one organization may apply Claude to several different use cases. Anthropic addressed this situation on September 10, 2024, when it introduced Workspaces in the Anthropic API Console. The stated purpose of the feature was to help developers manage multiple Claude deployments efficiently.

Anthropic defines Workspaces as "unique environments" that serve three broad ends. They let developers organize resources, they streamline access controls, and they allow custom spend limits and rate limits to be set at a more granular level.

Structurally, a Workspace is an abstraction layer for the developer's overall organization and its individual API keys. Anthropic aimed this layer at developers who use Claude across different environments, with development, staging and production as its examples, and across different use cases.

Grouping is the mechanism that makes the layer useful for organizing. Three kinds of resource can be gathered into logical groups: API keys, usage data and settings. The groups can be drawn to align with projects or with environments. A team that thinks in terms of environments could arrange its keys, usage data and settings around development, staging and production, while a team that thinks in terms of projects could give each project its own group.